**Need a curl command to delete a Claude chat**

*Question:* No SDK, just a shell. What's the command for removing one chat through the Claude API's compliance endpoint, and where does the key go?

**Answer:** Set `CLAUDE_CHAT_ID` to the chat's tagged ID (for example `claude_chat_abc123`) and `ANTHROPIC_COMPLIANCE_API_KEY` to your compliance API key, then call the Delete chat endpoint:

```bash
curl https://api.anthropic.com/v1/compliance/apps/chats/$CLAUDE_CHAT_ID \
    -X DELETE \
    -H 'anthropic-version: 2026-10-21' \
    -H "Authorization: Bearer $ANTHROPIC_COMPLIANCE_API_KEY"
```

The key travels in the `Authorization` header as a Bearer token, `-X DELETE` sets the HTTP method, and the `anthropic-version` header here is `2026-10-21`. Running this command permanently removes the chat and its associated messages and files, and there is no way to undo it.